A communications specialist has saved his Claude conversations to a file on his old desktop. He plans to drop it in a folder the whole office can open, fetch it from his new machine, and leave it there as a spare.

That plan is a poor fit for this file. When Claude Desktop connected to Claude for Government exports your data for a move to a new computer, the zip file it creates is not encrypted, so it must be kept private. He should copy it to the new computer only in a way that his organization allows, and then import it from Settings under Import and export. Once he no longer needs the file, he deletes every copy of it, on the old desktop, on the new machine, and anywhere it passed through. The export itself is an optional feature that an administrator can turn on.